**Which baseline to compare against: a guide to the earnings-analysis report template**

The earnings update template in the earnings-analysis skill (Anthropic's anthropics/financial-services repository) uses different reference points in different places. The right one depends on whose number is being discussed.

**If the number is the firm's rating or price target,** the baseline is the firm's earlier position. The page 1 header states whether the rating is maintained, raised or lowered, and shows the target as old → new when it has changed or as maintained when it has not. The header also holds the company name and ticker, quarter and year, current date, and the share price as of a stated date.

**If the number is the quarter's revenue,** the sample results bullet on page 1 compares it with both the firm's estimate and consensus. It goes on to name the driver, set segment year-over-year growth against estimates, relay what management highlighted and connect the beat to a thesis point.

**If the number is the firm's forecast,** the baseline is the prior report, whose date appears in a note under the Updated Financial Estimates table at the foot of page 1. Revenue, revenue growth, gross margin, EBITDA, EBITDA margin, adjusted EPS and P/E each get old, new and change columns for one fiscal year and a new estimate for the next. Growth and margin changes are in basis points.

**If the number is management's guidance,** the one-page Guidance & Outlook section compares it with prior guidance and with Street (analyst) estimates, assesses achievability and lists key assumptions. When guidance was provided, a table shows New Guidance, Old Guidance, Change and Street for revenue and EPS, followed by a brief "Our Take" assessment.